Out-of-range or suspicious tool arguments should be rejected before a call runs, and Anthropic's Zero Trust for AI Agents guide says that check can and should happen twice, once at the agent and once at the tool. For high-risk invocations it adds a human: the call waits for review, the intended action is described clearly, and the decision is logged so forensics can be performed later. The first control is called parameter validation and the second approval escalation.